**We've been running Claude Code with ZDR on pay-as-you-go API keys for a while. We'd like admin features now. Does moving to Enterprise mean giving up zero retention?**

No. An organization that uses Zero Data Retention (ZDR) for Claude Code through pay-as-you-go API keys can transition to Claude for Enterprise and keep ZDR for Claude Code while gaining administrative features. With ZDR on Claude for Enterprise, those capabilities include per-user cost controls, the analytics dashboard (usage metrics only, since contribution metrics are not available to ZDR organizations), server-managed settings and audit logs. Coordinate the migration with your Anthropic account team.